**I assumed `thenApplyAsync` is the method that puts my callback on the Anthropic SDK's async thread pool, given the name. True?**

It's the other way around. In the Anthropic Java SDK, the client's completion executor, which starts async requests and processes responses, runs callbacks chained onto a pending future with plain methods such as `thenApply`. `CompletableFuture` methods whose names end in `Async`, including `thenApplyAsync`, do not use the completion executor at all.

Streaming has an exception of its own. The handlers you subscribe to an async stream, as in `client.async().messages().createStreaming(params).subscribe(...)`, run on a separate executor named `streamHandlerExecutor`. So if you configure `completionExecutor` on the client builder, neither `Async`-suffixed callbacks nor stream handlers run on the executor you supplied there.